When a Zoom Team Chat integration is throttled for hitting a rate limit, three changes are advised: cache the results of list endpoints so they are not called over and over, group work into batches where that is possible, and retry requests with exponential backoff, a pattern that lengthens the delay between successive attempts. This advice appears in `rate-limits.md`, a reference file in the team-chat skill of the partner-built Zoom plugin for Claude, published in Anthropic's knowledge-work-plugins GitHub repository.